**Q: How granular is the location Anthropic works with on its commercial products? I've seen both "city" and "country" mentioned and can't tell which is true.**

Both are true, because they describe different uses on commercial products such as Claude for Work and the Anthropic API.

"City" belongs to the optional use. For Claude features like web search, Claude may determine location at the city/region level, and the input is the team member's IP address. Administrators and team members can disable this.

"Country" belongs to the mandatory use. For security and anti-abuse, Anthropic infers location at the country/region level, drawing on IP address and other signals. This can't be toggled off.

Both are coarse-grained, and Anthropic currently doesn't collect precise location data such as location inferred from GPS.